An online retailer has detached its Amazon S3 bucket from a merchandising assistant's workspace, and the delete of Anthropic's record of the bucket has finished. The team now wants Anthropic locked out, and it wonders whether the stored files vanish too.

For customer-owned storage with Enterprise Frontier Safeguards (EFS, in beta on Claude Platform), the way to remove Anthropic's access is to remove the bucket's IAM roles. The team uses whichever tool created them: CloudFormation, Terraform, or its own tooling, where the step is deleting that bucket's IAM roles.

The contents follow two different paths afterward. Sealed Safety Data remains in the bucket until the retailer deletes it. If the bucket also holds Transcripts and Safety Cases, its lifecycle rules go on expiring those files until someone changes the rules, so a team that wants to keep them needs to edit the rules.